**Giving implied brand voice more weight**

Patterns in how people talk become more prescriptive when a company has no official brand documentation. To reflect that, the score of 0.2 for "Inferred from conversational patterns" is lifted to 0.5, while the 0.4 for "Implicit patterns in templates or examples" becomes 0.6. Nothing changes for the other levels of the scale. Both increases depend on discovery finding zero AUTHORITATIVE sources, and they make up the adjusted explicitness scoring in the discover-brand skill of the Brand Voice plugin, which Tribe AI built for Claude Cowork.